Halfway through a chat with a bookkeeping assistant, a shop owner connects her invoicing plugin. The developer's code pushes the new tool onto the `tools` array of the next Claude API request, and the model's earlier reasoning no longer verifies.

Preserved thinking runs a prefix check, which confirms that nothing before a replayed `thinking` block has changed. Appending a regular, non-deferred tool fails it with `tool_set_changed`, so never add a tool that way mid-conversation.

A late tool has a safe route in two steps. First, append its definition to `tools` with `defer_loading: true`, which is safe while the tool is unreferenced. Second, announce it with a `tool_addition` block inside an appended `role: "system"` message.

This route requires a model that accepts mid-conversation system messages. Claude Sonnet 5, for example, does not accept them, and therefore does not accept `tool_addition` either.